**Q: Is `https://static.example.com/cma/keys/` OK as the issuer URL for agent identity tokens in self-hosted Claude Managed Agents?**

No, it has both a path and a trailing slash, and the issuer URL can have neither. It must be an `https://` URL such as `https://agents.example.com`, on a hostname that you can keep.

The issuer URL is where you publish the public keys for the tokens that your server signs to name each agent. Receivers, such as MCP servers and gateways, fetch the keys from it. A static web host is enough for this job. The Managed Agents server's own address is not a valid shortcut, because the server doesn't serve the keys at the paths that receivers fetch.